**Briefing: reviewing and testing in Taktile from Claude**

*Background.* Taktile's listing in the Claude marketplace on claude.com calls the product "the AI decision platform for financial services." By the listing's account, teams working in credit, fraud, onboarding and compliance rely on it to build automated decisions, run them and monitor them. AI models and Taktile Agents, the platform's agents, can be part of the decision logic. The listed plugin is a connector that links a Taktile workspace to Claude.

*Looking at decisions.* A user of the connector can find any decision in Taktile. Once it is found, its inputs and its outcome can be read, and versions can be compared.

*Trying out agents.* Two tools relate to the agent playground: `agents__invoke_agent_playground` and `agents__read_playground_session`. The first is named for invoking the playground and the second for reading a playground session.

*Credentials.* The connector includes `agents__list_credentials` and `agents__test_credential`, a pair named for listing credentials and testing one.

*Models and quotas.* A tool for listing models appears twice in the connector's tool list, once as `agents__list_models` and once as `ai__list_models`. Quotas have their own tool, `ai__get_quotas`.

*Audit.* The connector also lists `audit__list_events`, a tool whose name refers to listing events in the audit area.